Seeing Claude Code's own auto mode classifier requests one by one, instead of as a total, takes v2.1.349 or later and OpenTelemetry events, since the session transcript omits them. Expect that other auto mode checks may show up in the same list. With credentials like an API key, cloud account, or Enterprise `/login` sign-in, select the `api_request` events whose `query_source` attribute is `"auto_mode"`.